Someone looking to set a workspace-wide default for where inference runs, or to choose where a workspace stores data at rest, cannot do so on Claude Models on Google Cloud (Anthropic managed). The Claude Console does not even show the **Workspace geo** field for this platform. Both of these data residency controls, the workspace geo and the workspace's inference geo settings, are outside the developer's configuration there.